**`examples/session-stores/` and `examples/session_stores/`**

`examples/session-stores/` in the `anthropics/claude-agent-sdk-typescript` repository and `examples/session_stores/` in `anthropics/claude-agent-sdk-python` contain runnable reference adapters for the Claude Agent SDK's `SessionStore` interface, which mirrors session transcripts to external storage. There is one adapter per storage type. Each demonstrates how the two required methods, `append` and `load`, map onto that kind of backend. The TypeScript folder name uses a hyphen, whereas the Python folder name uses an underscore.